Rafael supports a translation agency that runs Claude Desktop on third-party (3P) with an LLM gateway. A translator files a ticket: she expected a separate large-window choice in the model picker, but her model is listed once, with no mention of window size. Rafael confirms that the model entry's `name` is the exact ID that the gateway's `/v1/models` endpoint returns, so a mismatch isn't the cause.

The explanation is another setting in the configuration. With `prefer1m` or `modelPrefer1mContext` set, a model whose `name` matches has one entry in the picker and no **1M context window** label. Rafael's configuration has `prefer1m` set, so the single unlabeled entry is the expected result. Without those settings, a missing 1M entry would send him to check `supports1m`, which takes effect only when the entry's `name` matches the picker's model ID.